# Timeline: Anthropic's Claude Enterprise Announcements, Dec 2 to Dec 18, 2026

These five articles appeared on Anthropic's Claude enterprise announcements page in December 2026. The first three were product or program news, and the last two were customer accounts.

**Dec 2, 2026.** "New ways to build with Claude on AWS" presented two offerings, Claude Managed Agents for Amazon Bedrock and Claude via AWS AI Factories. Anthropic says that they give customers more choice in how they build agents and where they deploy Claude.

**Dec 14, 2026.** Anthropic introduced the reseller program for the Claude Partner Network.

**Dec 15, 2026.** One day later, "Bringing Salesforce into Claude" announced the new Salesforce in Claude plugin. With it, sellers can research companies, prep for calls, review pipeline and draft updates to the CRM (customer relationship management system).

**Dec 17, 2026.** An article on T-Mobile said that the company was using Claude to improve how it builds technology and delivers better customer experiences. The range that it described ran from launching new wireless experiences to tackling complex engineering challenges in minutes.

**Dec 18, 2026.** The article on Morgan Stanley reported that the firm worked with Anthropic to create agents that trace information and investigate exceptions. The work used Claude to investigate financial differences and help fund administration, and the article said that it gave finance and fund specialists more time for work that requires their judgment.